**Q: We're a small team and we talk on Discord, not Slack. A colleague told me the plugin customizer's search patterns include Discord anyway. Is she correct?**

She is correct. The cowork-plugin-customizer skill, in Anthropic's knowledge-work-plugins repository, has a reference file named `search-strategies.md` that lists query patterns for gathering organizational context during plugin customization. For the chat category, the suggested search is "Slack" OR "Teams" OR "Discord", so Discord appears alongside the other two products.

To identify the organization's chat tool, the reference also suggests looking for two kinds of clues: channel mentions and integration discussions.